Midway through a delicate refactor, Grace sees new commits arriving on her branch from Claude. She likes the help on most pull requests but wants to finish this one alone.

The commits come from PR Steward, the agent that works on GitHub pull requests, and it can be stopped on a single pull request in two ways. Grace can remove the `claude-pr-steward-watching` label, or post this as a top-level comment on the open pull request:

```text
@claude stop
```

That command must be the whole comment, so any explanation for her teammates belongs in a separate one. Stopping by comment needs write access to the repository.

Both methods affect only that pull request. If Grace later wants PR Steward off or limited on every pull request that she opens, she changes her settings instead, under **PR Steward** in **Settings > Code** on claude.ai.